# How to send a full Messages request to the Claude API with curl

This request to the Claude API's Create a Message endpoint follows the example in the beta API reference.

1. Target `https://api.anthropic.com/v1/messages`.
2. Add three headers: `Content-Type: application/json`, `anthropic-version: 2026-10-21` and `Authorization: Bearer $ANTHROPIC_API_KEY`. The example also passes curl's `--max-time 600`.
3. Fill in the core body fields. Here `max_tokens` is 1024, `messages` holds one `user` turn, `model` is `claude-opus-5-5` and `stream` is `false`.
4. Put the system prompt in the top-level `system` field as an array of text blocks.
5. Select adaptive thinking with `"thinking": {"type": "adaptive"}`.
6. Define each tool in `tools` with a `name` and an `input_schema`. The schema has `"type": "object"`, a `properties` map whose entries have a `type` and a `description`, and a `required` list.

```bash
curl https://api.anthropic.com/v1/messages \
    -H 'Content-Type: application/json' \
    -H 'anthropic-version: 2026-10-21' \
    -H "Authorization: Bearer $ANTHROPIC_API_KEY" \
    --max-time 600 \
    -d '{
      "max_tokens": 1024,
      "messages": [{"content": "Hello, world", "role": "user"}],
      "model": "claude-opus-5-5",
      "stream": false,
      "system": [{"text": "Today'\''s date is 2024-06-01.", "type": "text"}],
      "thinking": {"type": "adaptive"},
      "tools": [{
        "input_schema": {
          "type": "object",
          "properties": {
            "location": {"description": "The city and state, e.g. San Francisco, CA", "type": "string"},
            "unit": {"description": "Unit for the output - one of (celsius, fahrenheit)", "type": "string"}
          },
          "required": ["location"]
        },
        "name": "name"
      }]
    }'
```

In this tool, `location` is mandatory because it appears in `required`, while `unit` is optional. The sequence `'\''` in the system text lets the shell keep the apostrophe of "Today's" inside the single-quoted body.